`output_behavior` is a setting on dream creation that decides where the result goes. It chooses between two outcomes: creating a new memory store, or updating the input store in place. The Anthropic CLI (`ant`) added it in version 1.23.0, released on 2026-08-13, after adding support for dreaming in version 1.17.0 on 2026-07-10.